Two maintenance tickets sit in the queue for a legal-trivia quiz app built on the Messages API. One says to move the app to a newer Claude model. The other notes that the backend rewrites earlier turns of the conversation and asks whether that harms the reasoning Claude returned before.

The `claude-api` skill, bundled with Claude Code, has a migration subcommand for each ticket:

```text
/claude-api migrate
/claude-api preserved-thinking-migration
```

`migrate` handles the model move. It gives step-by-step guidance for migrating to a newer Claude model, including breaking changes and behavior shifts.

`preserved-thinking-migration` handles the rewritten history. Edits to conversation history can invalidate `thinking` blocks, and this subcommand finds those edits, measures them, and fixes them.